Nadia runs a small bakery, has a paid Claude plan, and spent the morning typing to Claude Sonnet about a supplier order. With flour on her hands, she switches to speaking and wonders which model will answer her. In Claude's voice mode, as described in Anthropic's beta update of July 23, 2026, the starting model is whichever one the user last used in text chat. Because her most recent typed conversation was with Claude Sonnet, voice mode begins on Claude Sonnet. Had she last typed to Claude Opus, it would have opened on Claude Opus. The starting choice is not fixed for the session: she can move to Claude Opus or Claude Haiku from the model picker in the middle of the conversation.